**Q: I have a hook that rewrites tool inputs, and Claude Code in auto mode has started refusing some of those calls. Is my hook the cause?**

It may be. Under server-side classifier review, the server checks auto mode's actions as part of the session's model requests. If a hook or a mod changes an action's input after that review, Claude Code can deny the action with no verdict.

To confirm, read the denial. In interactive terminal and VS Code sessions on a direct connection to the Anthropic API, its text includes:

```
a hook changed this call's input after auto mode reviewed it
```

That wording is tied to those session types and that connection, so in other setups its absence doesn't rule out your hook.